**Why the Kotlin MCP client allows 10,000 tokens**

Thinking and the reply share one limit: `max_tokens` caps the two together. Since `claude-haiku-5-5` thinks adaptively unless it is told otherwise, a request to that model needs a limit with space for its thinking as well as its answer. The Kotlin chatbot in the Model Context Protocol (MCP) tutorial "Build an MCP client" allows 10,000 tokens for this reason. The figure lives in `MAX_TOKENS`, next to `MODEL` for the model name and `MAX_TOOL_TURNS` for the tool loop's limit of 10.

```kotlin
private const val MODEL = "claude-haiku-5-5"
private const val MAX_TOKENS = 10_000L
private const val MAX_TOOL_TURNS = 10
```